**`download_failed` browser state change (Claude Messages API)**

`download_failed` is an entry type in `state_changes`, the array of side effects on a `browser_state` block in `tool_result` content. It reports a file download that failed, or was cancelled, during the browser toolset call. The entry has the `download_id` of the download and its `url`. An optional `error` string of up to 4096 characters gives the failure or cancellation detail when that detail is known.

```json
{
  "type": "download_failed",
  "download_id": "d3",
  "url": "https://example.com/archive.zip",
  "error": "Connection closed before the file finished"
}
```